`agent-memory-2026-07-22` is the beta header for memory stores, the public beta feature of Claude Managed Agents that keeps small text documents across sessions. Developers using the SDK don't have to supply it by hand, since the SDK adds it automatically to every `client.beta.memory_stores.*` call. When the installed Python SDK has no `client.beta.memory_stores` attribute at all, the fix is to upgrade to the latest SDK release.